# Worked example: taking the dice server from a terminal to a Claude chat and back

Priya has finished the "Build your first MCP server for Claude" quickstart. Her MCP server, a JavaScript program that gives Claude a callable tool named `roll_dice`, is listening on `http://localhost:3000/mcp` and is registered in Claude Code as `quickstart`. She now wants to see the tool run in a chat on claude.ai before arranging hosting.

**Exposing the server.** Her server is still on her own machine, so she puts a tunnel in front of it, which allows it to be tested in Claude as a custom connector (a connector added to an account by URL).

**Running the test.** She works through the three checks that make up a custom connector test. First she confirms that Claude connects. Next she looks at the tool list and finds `roll_dice`. Last, she asks in a chat for three 20-sided dice and confirms that a real call to the tool takes place.

**Declining to share it.** A colleague asks for the URL so that customers can try the connector. Priya says no for now. The quickstart server has no sign-in, which means that anyone able to reach it can call its tools, and authentication has to be in place before real users connect.

**Shutting down.** With the test done, she presses `Ctrl+C` in the terminal running the server. Then, from the `mcp-quickstart` folder, she removes the Claude Code entry:

```bash
claude mcp remove quickstart
```

The output `Removed MCP server "quickstart" from local config` tells her that the entry is gone.